Pattern 17, "Test past the first nontrivial block", appears in the verifier patterns file of Anthropic's math-olympiad plugin. Before accepting a pattern from small cases, the verifier asks "what makes the small cases easy?", finds the parameter value where that degeneracy disappears, and requires the claim to survive at least one case beyond it. The file's example is "Checked m = 1, 2, 3: all blocks have rank 1." For m ≤ 3 the blocks are only 1×2, so rank 1 is forced; the first 2×2 block appears at m = 4, and there the claim fails.